**Q: A colleague insists we check tool arguments twice, once in the agent and again in the tool, and that risky calls wait for a person. Is she right?**

She is. Anthropic's "Zero Trust for AI Agents" guide says parameter validation "can, and should, happen on both the agent side and the tool side." Tool call arguments get validated before execution, just as user input does, and parameters that exceed expected ranges or contain suspicious content are rejected.

The guide also backs her second point under the name approval escalation. High-risk tool invocations should pause for human review. The system should display clear descriptions of the intended actions and log approval decisions, which supports the forensics needed for later explainability and justification.